**A curl call to Set Connector Request Block**

Set Connector Request Block, from the Claude API's beta Connectors API for Claude Enterprise organizations, is called as a POST with an empty body. The connector's directory ID goes in the path, and the key is an Admin API key with the `write:connector_requests` scope:

```bash
curl https://api.anthropic.com/v1/organizations/connector_request_blocks/$DIRECTORY_CONNECTOR_ID \
    -X POST \
    -H 'Content-Length: 0' \
    -H 'anthropic-version: 2026-10-21' \
    -H 'anthropic-beta: ce-connectors-2026-09-16' \
    -H "Authorization: Bearer $ANTHROPIC_API_KEY"
```